**Who can lower `.severity` in Claude Approvals**

When a classifier posts findings as review threads, policy conditions can test how serious the open ones are through `.severity`. A person who resolves a thread, or uses `@claude approvals resolve`, doesn't automatically bring that value down. It drops only when a rule names who is allowed to close findings, which is the job of the `findings` key in the policy file, `.claude/approvals.yml`. That permission is powerful: the people named can close findings with nothing fixed, reducing `.severity` and turning a failed review into a pass, so name few people.